Saving tokens by switching thinking off works on Claude Opus 5, where a Python Messages API call can look like this:

```python
client.messages.create(
    model="claude-opus-5",
    max_tokens=16000,
    thinking={"type": "disabled"},
    messages=[{"role": "user", "content": "..."}],
)
```

Claude Opus 5.6 always thinks and answers that setting with a 400 error. To migrate, change the model to `claude-opus-5-6` and either delete the `thinking` line or make its type `"adaptive"`. Then reduce thinking with a lower effort level, for example by adding `output_config={"effort": "low"}`.